Lena is a graduate student building a small app that calls Claude through Anthropic's API. She keeps leaving her terminal to look things up in the API reference and wishes the lookup happened where she writes code.

Claude Platform answers that need. It is a built-in plugin, added in Claude Code 2.1.349, that searches the Claude API docs as you build. Because it is built in, it ships with Claude Code. It comes with two conditions: the plan must be Pro, Max or Ultra, and the session must be an interactive terminal session. Lena has a Pro plan and works interactively in her terminal, so she meets both. If she later moves to a project where she doesn't want the documentation search, she can turn Claude Platform off from this command:

```
/plugin
```